**Q: Design essentials for ambitious agent systems, per Anthropic's startup guidance?**

There are three, and Anthropic's November 2025 article "Building AI agents for startups" says they should be incorporated from the start when a startup builds agents for larger challenges. The first is to build with modularity, so components can be swapped and capabilities added without a rebuild. The second is to make agent decisions visible, so the team can trace how a conclusion was reached. The third is to keep humans in the loop where it matters, with agents flagging specific situations for approval. The article presents incorporating all three as a requirement for building these larger systems successfully.